Changing a run's tool set and summarizing its history are both possible with the Go SDK's beta tool runner for the Claude API, provided the matching beta value is listed in `Betas`. To bring a tool in or take one away mid-run, the calls are `AddTools(tool)` and `RemoveTools(tool)`, paired with `anthropic.AnthropicBetaInlineTools2026_09_15`. For the summary, the call is `CompactBeforeNextTurn`, and the value that goes with it is `anthropic.AnthropicBetaCompact2026_09_04`.